**What can I read about trace settings when I look up an Anthropic telemetry destination in Terraform?**

The `anthropic_beta_telemetry_destination` data source in the Anthropic Terraform provider, which is in public beta, describes an OpenTelemetry destination that belongs to an organization. Its trace settings sit in a read-only `traces` block with four attributes. `content_mode` is a String that says what exported spans contain. `enabled` is a Boolean for whether the destination receives traces. `endpoint_url` is a String holding the full URL for trace delivery, and `max_content_bytes` is a Number that caps the content in one span.

```hcl
data "anthropic_beta_telemetry_destination" "example" {
  destination_id = "tdst_..."
}

output "trace_settings" {
  value = data.anthropic_beta_telemetry_destination.example.traces
}
```